A new engineer at a tutoring company has inherited a Windows video app and needs to sketch how a message gets from the tutor's machine to the student's. The Zoom plugin's Windows example for the Zoom Video SDK, in Anthropic's knowledge-work-plugins repository, describes this flow for the command channel, the SDK's way of exchanging custom data between participants. On the sending side, the app first calls `getCmdChannel()` to obtain the channel, then calls `sendCommand()` or `sendCommandToAll()`. On the receiving side, the message arrives through a callback, `onCommandReceived(sender, command)`, which hands over both who sent it and what it says. So the tutor's app fetches the channel and sends, while the student's app implements the callback and reacts when it fires. In the example's C++ code, the receiving callback is written this way:

```cpp
void onCommandReceived(IZoomVideoSDKUser* sender, const zchar_t* strCmd) override {
    m_cmdHandler->OnCommandReceived(sender, strCmd);
}
```